**What are the core session endpoints in the Zoom Video SDK API? Create, read, delete, change status.**

The collection path `/videosdk/sessions` takes GET to list sessions and POST to create one. A specific session lives at `/videosdk/sessions/{sessionId}`, where GET returns its details and DELETE removes it. Two subpaths change a session, and they use different methods: status updates are a PUT, while in-session event controls are a PATCH.

```
GET    /videosdk/sessions
POST   /videosdk/sessions
GET    /videosdk/sessions/{sessionId}
DELETE /videosdk/sessions/{sessionId}
PUT    /videosdk/sessions/{sessionId}/status
PATCH  /videosdk/sessions/{sessionId}/events
```